**An older config of ours uses `disableArtifact` to switch off the Artifact tool in Claude Code. Is that still the way to do it?**

Not any more. `disableArtifact` is deprecated, and `enableArtifact` is the key to use for turning the Artifact tool off. Set it to `false`:

```json
{
  "enableArtifact": false
}
```

`enableArtifact` can go in any Claude Code settings file: user (`~/.claude/settings.json`), project (`.claude/settings.json`), local (`.claude/settings.local.json`) or managed, which is what your organization deploys. Be aware that the switch is one-directional. A `false` in any file turns the tool off, and no other file can turn it back on.